Six values control how the Zoom Meeting SDK for Windows draws video. For VMs there is a software fallback, `ZoomSDKVideoRenderMode_GDI`. `ZoomSDKVideoRenderMode_D3D9` is a fallback, `ZoomSDKVideoRenderMode_D3D11` is standard D3D11, and `ZoomSDKVideoRenderMode_D3D11EnableFLIP`, D3D11 with the DXGI flip model, is rated best by the Zoom plugin for Claude. There is also `ZoomSDKVideoRenderMode_Auto`, plus the default `ZoomSDKVideoRenderMode_None` (value 0), which means auto. The choice is written to `InitParam.renderOpts.videoRenderMode`, and the values make up the `ZoomSDKVideoRenderMode` enum.